**Minimum checklist before creating a Managed Agents deployment?**

*I already create sessions through the API. What carries over, what's new, and what's mandatory?*

A scheduled deployment in Claude Managed Agents (beta, `managed-agents-2026-04-01`) is a session's ingredients plus two additions.

Carried over from sessions:
- `agent` and `environment_id` are both required, and they take the same shapes as in `sessions.create`.
- Files, GitHub repositories, memory stores and vaults are optional. Files and repositories need a cloud environment.

Added for the deployment:
- `schedule` says when to fire.
- `initial_events` holds the events that kick off each run.

Whatever you pass for `agent` and `environment_id` when you create a session today can be passed unchanged to the deployment.